**Self-test: six true-or-false statements about the Claude SDK tool runner**

The tool runner is a beta SDK helper that drives the agentic loop: it runs the tools Claude requests and sends back their results.

**1. Ruby's `runner.run_until_finished` returns only Claude's last message.**
False. On a runner created with `client.beta.messages.tool_runner(...)`, it returns all messages, as in `all_messages = runner.run_until_finished`.

**2. The Java SDK offers an `until_done()` shortcut.**
False. Java code iterates the `BetaToolRunner` until it is exhausted and retains whichever message came last:

```java
BetaMessage finalMessage = null;
for (BetaMessage message : runner) {
    finalMessage = message;
}
```

**3. Go obtains the final message with `RunToCompletion`.**
True. The call is `finalMessage, err := runner.RunToCompletion(ctx)`, on a runner built by `client.Beta.Messages.NewToolRunner`.

**4. A Rust program can use the tool runner.**
False. The Rust SDK has none, so a Rust program handles tool use with the manual loop.

**5. Defining a tool function as async turns on async tools.**
False. Async tools are a Messages API feature that lets Claude keep working during a slow tool's run, and the tool runner doesn't support them. They are unrelated to async functions in application code.

**6. The runner treats a call to the async tools feature's wait tool as a call to an unknown tool.**
True. It responds with an error such as `Error: Tool 'wait' not found`. A tool function cannot report a still-running result either.